The engineering lead at a ticket-booking company is planning next quarter's releases. One proposal lets customers log in with their Claude account, and he has to decide how much stability to expect from it and which terms apply.

That capability is Sign in with Claude on Claude Platform, and it is a Beta Service, meaning prerelease software. Anthropic provides it under the company's agreement with Anthropic, such as the Commercial Terms of Service, together with the Service Specific Terms.

Two points matter for his plan. Endpoints, parameters and behavior can change while the beta lasts, so an integration written now may need revising. The feature also might not be suitable for production use, which he has to weigh before putting it in front of paying customers.